Before moving Claude Code sessions behind the company's own proxy, an IT administrator lists every service those sessions could reach. She builds the list only from the named access groups in Claude Tag, and a colleague points out that Claude in one Slack channel calls a wiki that isn't on it.

Those groups are bundles, but they aren't the only source of access. A connector or domain that an admin adds directly to Slack, a workspace, or a channel reaches Claude Tag sessions there with no bundle involved. A connector whose access is set at **Everywhere**, under **Assign access** on the connector's page, also reaches other cloud sessions.

For sessions behind the self-hosted Agent Proxy (public beta), her inventory therefore needs the bundles, the directly added connectors and domains, and the connectors assigned at **Everywhere**.